**How do I see how many tokens a tool-calling request to Claude consumed? Is there a separate report for that?**

Read the `usage` metrics in the response, as you would for any other Claude API request. A prompt that uses tools gets both an input token count and an output token count there. For a client tool, one that your application runs, a full round trip has two requests: the first returns Claude's `tool_use` block, and the second sends your `tool_result`. Each response reports its token counts. Some server tools, such as web search and code execution, also add usage-based charges on top of tokens.